Connecting an MCP client to an organization's services one at a time, and authorizing each manually, is work that would otherwise fall on the end user. The Model Context Protocol extension that removes this step builds on the company's existing enterprise identity provider (IdP). It comes from SEP-990, a proposal created on 2025-06-04 that has since reached Final status. Because that proposal is not updated after finalization, the current MCP specification and changelog take precedence over it.